A grocery-delivery company has a dozen workers whose identities all start with `delivery-`. A developer enters `delivery-` as the allowed subject, expecting every worker to reach the Claude API. None of them can.

In Workload Identity Federation, a federation rule's `subject_prefix` is compared with the JWT's `sub` (subject) claim, and despite the name it acts as a prefix only when it ends in `*`. Any other value must match exactly. So `delivery-*` covers `delivery-router`, while `delivery-` matches only that precise string. The comparison is case-sensitive, so `Delivery-router` would still fail. The Claude Console's authentication history records such failures as `match_subject_prefix`.

If the subject matches and the exchange is still denied, look at the rule's `claims` map. Decode the JWT and compare every key in that map with the top-level claim of the same name.